**Controlling how finely Claude cites a list or transcript**

Sentence splitting does not suit every source. A transcript, a bulleted list or a text with special formatting may need citable units that the developer picks. With the Claude API citations feature, which ties claims in a response to passages in supplied documents, both PDF and plain text inputs are chunked into sentences automatically. The type that hands granularity to the developer is the custom content document, and it is also the one to pick when citations need to be more granular.